# Comparing the 10 pre-set themes in theme-factory

The theme-factory skill in Anthropic's GitHub repository anthropics/skills is a set of instructions and resources that Claude uses to style artifacts. Its pre-set themes share a structure and differ in character.

**What the themes have in common.** Each one supplies a cohesive color palette with hex codes, complementary font pairings for headers and body text, and a distinct visual identity suitable for different contexts and audiences. The skill's stated aim is consistent, professional styling for presentation slide decks.

**How they differ.** The skill gives each theme a one-line description.

| No. | Theme | Description |
|---|---|---|
| 1 | Ocean Depths | Professional and calming maritime theme |
| 2 | Sunset Boulevard | Warm and vibrant sunset colors |
| 3 | Forest Canopy | Natural and grounded earth tones |
| 4 | Modern Minimalist | Clean and contemporary grayscale |
| 5 | Golden Hour | Rich and warm autumnal palette |
| 6 | Arctic Frost | Cool and crisp winter-inspired theme |
| 7 | Desert Rose | Soft and sophisticated dusty tones |
| 8 | Tech Innovation | Bold and modern tech aesthetic |
| 9 | Botanical Garden | Fresh and organic garden colors |
| 10 | Midnight Galaxy | Dramatic and cosmic deep tones |

Two descriptions use the word "warm": Sunset Boulevard pairs it with vibrant sunset colors, and Golden Hour with a rich autumnal palette. Golden Hour and Arctic Frost both refer to a season, autumn in the first case and winter in the second. Modern Minimalist is the only theme described as grayscale, and Ocean Depths is the only one whose description includes the word "professional."